Java 8 is the oldest release that the Anthropic Java SDK (`com.anthropic:anthropic-java`) supports, and every later JDK is supported too. The SDK is Anthropic's library for calling the Claude API from Java, and its API calls are identical on all supported JDKs. This line, for instance, is written the same way on Java 8 and on JDK 25:

```java
Message message = client.messages().create(params);
```

What can differ is the program around the call: Anthropic's examples use JDK 25's bare `void main()` and `IO.println()`, and earlier JDKs need `public static void main(String[] args)` in a class and `System.out.println(...)`.